Context injection and bridge handlers are supplied through user scripts in the iOS guidance of the Zoom plugin for Claude, a partner-built plugin in Anthropic's knowledge-work-plugins repository. Adding those scripts is the second of seven steps in the WKWebView lifecycle that the plugin's virtual-agent skill lays out. The step ahead of it, which opens the whole setup, is creating a `WKWebViewConfiguration` and a `WKUserContentController`.